**Measuring whether tool calls from code pay off**

Comparing billed input tokens across two runs of a representative traffic sample shows whether letting Claude script its tool calls is worthwhile. One run leaves `allowed_callers` off the tool definitions, which keeps the tools direct-only. The other includes it with a code execution tool version such as `code_execution_20260120`, the earliest supported. The test belongs ahead of any broad rollout, since starting a container and generating a script add a small fixed cost that fewer model round trips and tool-result tokens must outweigh. On the Claude API, this feature is called programmatic tool calling.